Pursuit, which offers a plugin in the Claude marketplace, says it monitors 170,000+ public sector entities. The material it reports watching falls into four kinds: council meetings, budget documents, strategic plans and FOIA (Freedom of Information Act) procurement data. Pursuit states that the purpose of this monitoring is to surface buying signals to go-to-market (GTM) teams.